# Decision guide: handling refusals in a Claude API Message Batch (beta)

Three optional fields in a request's `params` on the beta endpoint `POST /v1/messages/batches` deal with a model that declines a request. They solve different problems.

**You want the server to retry for you: use `fallbacks`.** This field opts in to server-side retry on one or more substitute models when the requested model declines for policy reasons. Entries are tried in order, so the second runs if the first also declines. The string `"default"` asks for the requested model's server-defined default fallback configuration:

```json
{"fallbacks": "default"}
```

Some models don't support fallbacks. On those models a list of fallback models returns a 400 error, whereas `"default"` runs the request on the requested model alone and a declined request stays declined.

**You are sending the retry yourself and the refused prefix was cached: use `fallback_credit_token`.** Copy the token from the refusal's `stop_details` into the retry. Cache-creation tokens for the prefix that was warm on the refused model are then charged at the cache-read rate. Redemption requires the same organization, workspace and platform, an eligible fallback model, the same request body (optionally extended by one appended `assistant` message holding the partial response), and a retry within 5 minutes of the refusal. Anything else is a 400.

**You want to know whether the turn can be continued: use `resumption`.** With `{"type": "enabled"}`, a refused response omits any incomplete block from `content`, and `stop_details.resumption` says whether a token continues the turn. After a refusal, that token is for another model. The same behavior covers stops at `max_tokens`, the server timeout and `pause_turn`. The default, `{"type": "disabled"}`, returns no token.